Carta Healthcare used Claude to reduce the time needed for clinical data abstraction by up to 66% while improving data quality, according to Anthropic's case study on the company. Abstraction means finding the answers that clinical registries need inside hospital documentation. The case study gives the cost savings on abstraction work as "+50%." It also credits Claude with enabling Carta to process clinically complex questions that were previously impossible to automate. Carta's extraction pipeline used Claude Haiku 3.5 and Claude Sonnet 4 in its first phase.